**Learning cell types directly from spatial data**

Cell type assignments and representations that account for spatial context can be learned straight from a spatial transcriptomics dataset, with initial cell type predictions (from a reference, for instance) as an optional input. The scvi-tools skill of Anthropic's bio-research plugin covers a semi-supervised method for this purpose, called resolVI. Anyone looking for it in `scvi.model` is in the wrong module, because its class is `RESOLVI` in `scvi.external`.

```python
model = scvi.external.RESOLVI(adata, semisupervised=True)
```